Before writing any code, the maker of a board game companion app spends an hour hunting for a switch. Players will upload rulebooks and ask about disputed turns, and she assumes that she must pick a special model or turn on document reading somewhere.

No such step exists on Claude Platform. PDF support, which lets Claude answer questions about the text, pictures, charts and tables in a PDF, is available on every Claude model. It is always on in both the Messages API and Managed Agents. In the Messages API, she adds a `document` content block to the user message, followed by the player's question.

The conditions to check concern platforms and files. Amazon Bedrock, Amazon Bedrock (bedrock-runtime) and Claude Models on Google Cloud (Google managed) accept base64 sources only. On Microsoft Foundry, `file_id` sources need a Hosted on Anthropic deployment. Rulebooks must be standard PDFs without passwords or encryption.